**Isn't there one big migration guide for moving between Claude models?**

*I fetched the Claude Migration Guide page expecting every upgrade step in a single document, and found a list of other guides.*

That's how it is organized. Claude model migration guides are written per model, and the Migration Guide page lists them:

```
https://platform.claude.com/docs/en/about-claude/models/migration-guide.md
```

Reading up on a migration therefore takes two steps. First, fetch that page to see which per-model guides exist. Then fetch the guide for your target model, meaning the model you are moving to. If an agent is doing the research for you, tell it to make the second fetch as well, because the first page serves to locate the right guide.